# Questions and answers on Zoom RTMS details

These answers about Zoom Realtime Media Streams (RTMS) come from the RTMS quickstart in the partner-built Zoom plugin for Claude.

**What does a `mediaTypes` value of 9 mean in RTMSManager?**
It selects audio plus transcript. RTMSManager, the library in Zoom's official RTMS samples, reads `mediaTypes` as a bitmask in which AUDIO is 1 and TRANSCRIPT is 8. The expression `RTMSManager.MEDIA.AUDIO | RTMSManager.MEDIA.TRANSCRIPT` therefore evaluates to 9.

**How does a server answer `endpoint.url_validation`?**
It returns JSON shaped as `{ plainToken, encryptedToken }`. The `plainToken` field echoes `payload.plainToken`. The `encryptedToken` field is the HMAC-SHA256 hex digest of that same value, keyed with the webhook secret token stored in `ZOOM_SECRET_TOKEN`.

**Can an app receive every webinar participant's stream?**
Not necessarily. Full audio and video streams exist for panelists, but individual streams for attendees may not be available.

**How many individual camera streams could an app select?**
According to a note dated March 2026, RTMS supported one selected participant camera stream at a time. The mechanism combined `VIDEO_SINGLE_INDIVIDUAL_STREAM` with `VIDEO_SUBSCRIPTION_REQ`.

**What keep-alive tolerance did the media socket have?**
The same March 2026 note put it at about 65 seconds. The figure was given as approximate.

**Which options did the transcript handshake support?**
As of that March 2026 note, transcript handshakes supported `src_language` plus `enable_lid`.